# Briefing: Building and Launching a Zoom Video SDK for Windows Release

**Scope.** This briefing covers the runtime library setting, the Git Bash build command and the files needed in the output folder, as laid out in the Build Errors Guide of the Zoom plugin in Anthropic's knowledge-work-plugins repository.

**Runtime library.** In Visual Studio, C/C++ → Code Generation → Runtime Library is set to Multi-threaded DLL (/MD) for a Release build. The Debug counterpart is Multi-threaded Debug DLL (/MDd).

**Command-line build.** From Git Bash, the guide runs MSBuild on the `.vcxproj` file as follows:

```bash
MSYS_NO_PATHCONV=1 "/c/Program Files/Microsoft Visual Studio/2022/Community/MSBuild/Current/Bin/MSBuild.exe" \
    YourProject.vcxproj \
    /p:Configuration=Release \
    /p:Platform=x64 \
    /t:Build \
    /verbosity:minimal
```

Three points apply. Setting `MSYS_NO_PATHCONV=1` avoids path conversion issues. MSBuild.exe is called by its full path inside quotes. Paths containing spaces have to be quoted or escaped.

**Output folder.** The recommended Post-Build Event, entered at Build Events → Post-Build Event → Command Line, delivers both the SDK binaries and the config file to the output folder:

```cmd
xcopy /Y /D "$(SolutionDir)SDK\bin\*.*" "$(OutDir)"
xcopy /Y /D "$(ProjectDir)config.json" "$(OutDir)"
```

**Known failure.** When the SDK DLLs are absent from the output directory, this message appears:

```
The code execution cannot proceed because sdk.dll was not found.
```

The first `xcopy` line above is the guide's fix for it. The manual alternative is to copy all DLLs from `SDK\bin\` into the output directory.